Creating, getting, listing, running, and deleting Explorer queries, the form in which blockchain results are saved, corresponds to five tools: `create_explorer_query`, `get_explorer_query`, `list_explorer_queries`, `run_explorer_query`, and `delete_explorer_query`. Explorer visuals have three of their own: `create_explorer_visual`, `get_explorer_visual`, and `delete_explorer_visual`. Together these are the Explorer tools of the Allium connector for Claude, as named in its Claude marketplace listing.